On Cloud Run, a service may have an attached service account and also hand its own Google credentials object to the SDK client for Claude Models on Google Cloud (Anthropic managed). The object is used, because it ranks above Application Default Credentials. A token provider passed at creation would outrank both. This first-match order (token provider, then credentials object, then Application Default Credentials) is the client's credential precedence.